Switching Claude models does not move persistent agent memory out of beta. Whether a Claude Managed Agents session runs on `claude-opus-5-6`, `claude-sonnet-5-6`, `claude-haiku-5-5` or any other supported model, the feature that lets the agent keep information from one session to the next carries a beta label. That feature is called memory stores, and no supported model offers it at a status other than beta.